Most of the computer use setup written for Claude Opus 5 disappears when the request targets Claude Opus 5.6 on the Claude API. These were the Python arguments on Claude Opus 5, passed to `client.beta.messages.create`:

```python
model="claude-opus-5",
betas=["computer-use-2025-11-24"],
tools=[
    {
        "type": "computer_20251124",
        "name": "computer",
        "display_width_px": 1024,
        "display_height_px": 768,
    }
],
```

For Claude Opus 5.6, the `betas` line is deleted, along with `name`, `display_width_px` and `display_height_px`. The call becomes `client.messages.create`, and one key remains in the tool entry:

```python
model="claude-opus-5-6",
tools=[{"type": "computer_toolset_20260801"}],
```